**I've collected plenty of Claude Code telemetry, but I'm unsure what to do with it. Does Anthropic's monitoring guide show how metrics turn into action items?**

Yes, the sample Claude Code Productivity Report in anthropics/claude-code-monitoring-guide illustrates this with three recommendations. Because the MultiEdit tool has a 92% acceptance rate but relatively low usage, it suggests a 30-minute workshop on complex editing scenarios. For cost guardrails, it proposes alerts for sessions exceeding 5,000 tokens to spot optimization opportunities. And since the Write tool has a lower acceptance rate, 65%, it recommends improving the prompts used with it. All three rest on sample data, so they demonstrate the reasoning from a metric to a recommendation, not real results.